Capping what one Claude Platform workspace spends in a month starts at `platform.claude.com/spending/spend-limits` in the Claude Console. After the workspace is selected under **Workspace limits**, the **Monthly spend limit** entry offers **Set limit** or **Adjust limit**. An email when spending reaches a chosen amount is an option for organizations billed directly by Anthropic, configured with **Add notification** or **Edit** beside **Email notifications**. The monthly cap itself is the workspace spend limit.